**Can Claude for Government sign-in start at the identity provider?**

*For most of our tools, staff begin at our identity provider and click through to the app. Can we tell people to get into Claude for Government the same way?*

No. Sign-in to Claude for Government has to begin at a Claude app, such as Claude Desktop, or at the web portal. From there, Claude for Government sends the person on to your agency's identity provider. When you write instructions for staff, point members to the Claude app they will use. Administrators can start at the web portal, which is your agency's Claude for Government address followed by `/gateway`, where entering a work email and selecting **Continue** opens the agency's usual sign-in page.